For board reporting, compensation decisions or measuring performance over a year, actual results are compared with the budget, a baseline fixed at the start of the year and typically left unchanged. For day-to-day operational management and catching emerging issues, the baseline is the forecast, which gets refreshed monthly or quarterly so that it reflects current expectations. This split between Actual vs Budget and Actual vs Forecast comes from the variance-analysis skill of the finance plugin in Anthropic's knowledge-work-plugins repository.